A university library ended its pilot that let Claude search an internal catalog server, and Tomasz has been asked to take the whole connection down. He isn't sure where to begin.

The pilot ran on MCP Tunnels, the private beta that links Claude to MCP servers inside a private network. Decommissioning a tunnel has four steps, in this order:

1. Get the tunnel ID.
2. Stop the deployment.
3. Archive the tunnel through the Tunnels API.
4. Remove the stored credentials.

The ID is read from the stored credentials that step 4 deletes, and the archive call needs it. On a Helm (Kubernetes) deployment:

```shell
TUNNEL_ID=$(kubectl get secret mcp-tunnel -n mcp-tunnel \
  -o jsonpath='{.data.tunnel-id}' | base64 -d)
```

On Docker Compose:

```shell
TUNNEL_ID=$(sudo cat tunnel-data/tunnel-id)
```